**My workflow branches: check a shipment's status, and only if it's late, pull the carrier history. I assumed branching needs the model in between. True?**

Not with programmatic tool calling. In this Claude API feature, Claude writes a Python script that runs in a code execution container, and the branch can live in that script: call the status tool, inspect the result, and call the history tool only when the shipment is late. One script may contain many tool calls, made serially or in a loop, plus preprocessing before them and post-processing after them. Multistep workflows and conditional logic are among the main uses, since tokens and latency are saved when the model is not sampled between calls.

You need the code execution tool at version `code_execution_20260120` or later, and both tools must list it in `allowed_callers`.